Chloe is writing a mock Model Context Protocol (MCP) server for integration tests. One test needs the exact reply a server sends when a name in the HTTP headers disagrees with the name in the request body.

That reply is `HeaderMismatchError` in MCP 2026-07-28. It is a full JSON-RPC error response with three members: `jsonrpc` set to `"2.0"`, an optional `id` holding the request ID, and an `error` object whose `code` is `-32020`.

```json
{
  "jsonrpc": "2.0",
  "id": 1,
  "error": {
    "code": -32020,
    "message": "Header mismatch: Mcp-Name header value 'foo' does not match body value 'bar'"
  }
}
```

Because `id` is optional, Chloe adds a second test case that omits it. Her mock sends both over HTTP with status `400 Bad Request`, which is mandatory for this error. The same response shape covers required headers that are missing or malformed.